**Handing a recurring bug to engineers**

Three of Hannah's biggest accounts have reported intermittent server errors this week. As a Tier 2 agent she cannot fix the problem herself, and the developers sent her last handoff back with questions about how to reproduce the bug and whom it affected.

The `/escalate` command in Anthropic's Customer Support plugin packages an escalation for engineering, product or leadership. The package carries full context, reproduction steps and business impact, which are the things Hannah was asked for last time. She would write something like the README's illustrative example:

```
/escalate API returning 500 errors intermittently — 3
     Enterprise customers reported this week
```

In that example Claude pulls ticket history, identifies the affected accounts, structures reproduction steps and assesses business impact. It then generates a structured escalation for engineering.